**STS says `GetWebIdentityToken` doesn't exist. Why?**

*Setting up Workload Identity Federation from AWS to the Claude API. My STS client claims there is no such operation.*

Check two things: the endpoint and the AWS SDK version. AWS STS offers `GetWebIdentityToken`, the call that issues the OIDC token you exchange for Claude API access, on regional STS endpoints only. Pin your client to a specific region such as `us-east-1`. In Python with boto3, that looks like this:

```python
import boto3

sts = boto3.client("sts", region_name="us-east-1")
```

The AWS CLI equivalent is adding `--region us-east-1` to `aws sts get-web-identity-token`. Then confirm that the version of the AWS SDK installed in the workload actually includes the `GetWebIdentityToken` API, and move to one that does if it is missing.